**Q: My understanding is that Canary Data is pitched as a standalone tool, something you run in place of other financial MCPs. Is that right?**

No. The Canary Data listing on the Claude marketplace makes the opposite pitch. It says that "Canary plays well with other financial MCPs" and that, combined with them, it makes Claude into a world-class investment analyst. The plugin's tagline strikes the same note: "Perform world-class investment analysis". Both the "world-class" wording and the statement about working alongside other financial MCPs are claims made in the listing itself. The listing presents Canary Data as one part of a combination of financial MCPs used with Claude.